**How Claude Code reports an oversized auto memory file**

Going past 200 lines or 25KB puts the auto memory file over its load limit in Claude Code. Since release 2.1.354 on December 21, 2026, users have been told when that happens, once through a start-up warning and also through a line shown by `/status`. The file that these limits and notices apply to is auto memory's `MEMORY.md`.